**What is AdWhispr Ads & Marketing Agent, and where do I find it?**

AdWhispr Ads & Marketing Agent is a plugin listed in the Claude marketplace at claude.com/marketplace/plugins/adwhispr-ads-marketing-agent. Its listing describes two jobs. The first concerns your own advertising: you can launch, manage and optimize your own ad accounts from chat. The second is research, and it reaches beyond your accounts, since the plugin lets you look into any brand's ads. The listing page carries an "Add to Claude" link, which opens in a new tab.